The **Beta** badge on an MCP tunnel's page in claude.ai is one of three signs that the tunnel dates from the research preview. The other two are a **Beta token** shown on the page and the absence of a **Connect tokens** section. If you already have a tunnel whose page shows any of these, read "Upgrading from research preview" before you follow the Claude Enterprise tunnel removal steps.